A parking garage operator wants a Claude workspace for every site's help kiosk, with a separate Google Cloud Storage bucket per city, and plans to watch the dashboard for warnings as it expands. No warning would come. Under Enterprise Frontier Safeguards (EFS, in beta), Anthropic limits both the number of customer-owned buckets and the number of workspaces. Past a limit, data doesn't arrive in the bucket, and the Claude Console displays no error. Anyone wanting more than one bucket or many workspaces should talk to their Anthropic account team before selecting or attaching a bucket.

A second situation needs the same conversation. An organization on Claude Models on Google Cloud (Anthropic managed) that uses Legacy Zero Data Retention might have its Sealed Safety Data sent to Anthropic-managed storage at first.